# Questions and answers on getting started with Claude Code isolation

**Do I need a GitHub account for a Claude Code cloud session?**
Usually you do if the work is in a GitHub repository, and the account must be connected. The exception is a launch from the CLI with `--cloud` in which Claude Code bundles your local repository and uploads it. A Claude subscription is required either way.

**Is Docker Sandboxes a Claude Code feature?**
No. Docker offers it as a standalone product. It can run Claude Code inside a microVM, and that microVM has its own Docker daemon.

**Must I write a dev container from scratch?**
You don't have to. A dev container is an editor-managed Docker container with your project mounted in, and the claude-code repository publishes an example that includes a default-deny iptables firewall. After copying it into your repository, edit the pinned Claude Code version, the base image, and the firewall allowlist so they suit your environment.

**Can I isolate the whole Claude Code process without Docker?**
Yes, with the sandbox runtime, which is a beta research preview whose configuration format may change. Install it under a prefix outside every path you allow writes to, configure `~/.srt-settings.json`, and launch from your project directory:

```bash
npm install -g @anthropic-ai/sandbox-runtime
srt claude
```

**What should I do after leaving such a session unattended?**
Review the paths that you left writable in the sandbox runtime. If the host is Linux or WSL2, extend the review to everything the session created.